Technicians at a dental lab want a colored light beside each case summary that Claude Managed Agents is preparing: working, waiting, recovering or over. The developer would rather not keep a stream open per case.

Webhooks, which are signed HTTPS POSTs from Anthropic to your endpoint, offer four `session.status_*` types that match those lights:

- `session.status_run_started` fires on every transition to `running`, so a single session can produce it repeatedly.
- `session.status_idled` means the agent awaits input or the session paused at its budget. With async tools, it might not fire for a call that waits on you.
- `session.status_rescheduled` means a transient error occurred and the session is retrying automatically.
- `session.status_terminated` means the session ended, on completion or on error.

Delivery order is not guaranteed, so set the light from the fetched session. In the Python SDK that call is `client.beta.sessions.retrieve(data.session_id)`, where `data` is the event's `data` object.